**We pass the tool-search beta header through our LLM gateway, so MCP tool search in Claude Code should work, right?**

The header alone isn't enough. For MCP tool search to work through a gateway, Claude Code expects three things to be forwarded together: the `defer_loading` fields on tools, the `tool_reference` blocks, and the `anthropic-beta` value that goes with them.

Working requests don't prove that tool search is active. On v2.1.305 or later, after a `400` or `422` that names tool search or that it doesn't recognize, Claude Code retries without those fields and blocks, and developers continue with MCP tools loaded upfront. Confirm that your gateway passes on the body parts as well as the header value.